Facing a dispute with a distributor, an employment-turned-commercial lawyer isn't sure how much material staff should be told to keep. She hopes software can settle it for her.

The `legal-hold` skill, in the litigation-legal plugin of Anthropic's claude-for-legal repository, will help but does not make scope calls alone. Scope is the range of subject matter that a legal hold covers. The skill proposes one from matter context, which it loads from the matter's `matter.md` file of counterparty, facts and key custodians. The user then confirms it.

The reason is that errors cost something in both directions. In the skill's words: "Scope too broad = operational burden. Scope too narrow = spoliation risk." Spoliation refers to the loss or destruction of material that should have been preserved. Weighing the two is left to her judgment.